**Don't leave a new message sitting behind a wait**

Someone writes to your agent while a slow tool is busy, and the message should be handled now, not when the tool finishes. For an application based on the sample Python async tool loop for the Claude Messages API, that means finding every point where the code waits and ending the wait when user input arrives. There are two such points. One comes after Claude ends its turn while a call is running. The other is the hold, in which the loop delays answering a `wait` call.